**Q: Which scope string for Entra tokens when calling Claude via Foundry in TypeScript, and where does it go?**

The scope is `https://ai.azure.com/.default`. With the Anthropic SDK for Microsoft Foundry (`@anthropic-ai/foundry-sdk`), you use it for Azure AD (Microsoft Entra) authentication by passing it as the second argument to `getBearerTokenProvider`, after the credential:

```ts
import { getBearerTokenProvider, DefaultAzureCredential } from '@azure/identity';

const credential = new DefaultAzureCredential();
const scope = 'https://ai.azure.com/.default';
const azureADTokenProvider = getBearerTokenProvider(credential, scope);
```

The scope goes into the token provider. The `AnthropicFoundry` constructor then receives the finished `azureADTokenProvider` together with `resource`, the name of your Foundry resource, to access the Claude API via Microsoft Azure AI Foundry.